**Q: My Google Cloud bucket for Enterprise Frontier Safeguards is built. I was going to delete the Terraform directory, since I can surely copy the command from the Claude Console again if I need it. Fine?**

Don't delete it. Hold on to the entire folder where you applied `customer-bucket-setup-gcs.tf`, and save the full `terraform apply` command with its `-var` values.

For customer-owned storage in Enterprise Frontier Safeguards (beta), the Claude Console stops showing that command once setup succeeds. If you work in the Console, that point is when **Test setup** passes. With the Admin API, it's when your bucket is activated. You may need both pieces later, because the general remedy for a failed apply or test is applying again from the same folder with the same values.